**Reference sheet: three tool groups in OKX-Global-ATK-Simple**

**Plugin:** OKX-Global-ATK-Simple
**Where it is listed:** the Claude marketplace, with an "Add to Claude" option
**Stated coverage:** crypto markets, smart money, news and portfolio data

The plugin's listing names its tools in alphabetical order, and the first part of each name sorts them into groups. This sheet records the first three groups exactly as they are spelled.

The `account_` group comes first and has eleven names:

```
account_get_asset_balance
account_get_balance
account_get_bills
account_get_bills_archive
account_get_config
account_get_max_avail_size
account_get_max_size
account_get_max_withdrawal
account_get_positions
account_get_positions_history
account_get_trade_fee
```

Three names follow under `dca_`:

```
dca_get_order_details
dca_get_orders
dca_get_sub_orders
```

Four more appear under `dcd_`:

```
dcd_get_currency_pairs
dcd_get_order_state
dcd_get_orders
dcd_get_products
```

All eighteen names share one pattern, which is a group prefix, then `get`, then the rest of the name. Several come in close pairs that need careful reading. The tool `account_get_bills` sits beside `account_get_bills_archive`, and `account_get_positions` beside `account_get_positions_history`. Likewise, `account_get_balance` is a different name from `account_get_asset_balance`, and `account_get_max_size` differs from `account_get_max_avail_size`. The names `dca_get_orders` and `dcd_get_orders` are separated only by the third letter of the prefix, so anyone referring to one of these tools should check whether the prefix is `dca_` or `dcd_`.